**`betaZodTool` versus `betaTool()`, `@beta_tool` versus `BetaRunnableTool`**

These Claude SDK helpers define tools for the beta Tool Runner, and they differ in whether they protect the tool's `run` function. TypeScript `betaZodTool` (Zod schemas) and Python `@beta_tool` on a function with typed parameters test the input against the schema and never invoke `run` on input that fails. TypeScript `betaTool()` and PHP's `BetaRunnableTool` forward whatever was parsed. The difference matters under `eager_input_streaming`, which removes the API's own validation. For the latter two helpers, add validation inside `run` or keep the option off for that tool.